**Q: I've always assumed an Android app with the Zoom SDK has to ship `armeabi-v7a` or it won't run on most phones. Isn't that so?**

No. The SDK Size Optimization guide in the Zoom plugin of Anthropic's knowledge-work-plugins repository says most modern Android devices, meaning those from 2017 and later, use the `arm64-v8a` CPU architecture. It advises including `armeabi-v7a` only when an app needs to support older 32-bit devices. If that requirement doesn't apply, the app module's `build.gradle` can use `abiFilters 'arm64-v8a'` alone. By the Zoom Developer Forum figures the guide cites, that brings the APK to about 71 MB, compared with about 97 MB when both architectures are included.